The `max_uses` parameter of the Claude Platform web fetch tool limits the number of fetches in a turn, but it has an exception. With Resumable Messages, a feature in beta, a turn that is resumed with a resumption token can exceed `max_uses`. The exception matters to developers who set the parameter as a mitigation against data exfiltration.